Ingrid, a computer vision researcher, wants to run her own filter on each frame of a participant's video during a call on Windows. A finished picture in a window does not help her; she needs the frame data.

The Zoom Video SDK exposes this through the raw data pipe. As the Zoom plugin's guide in anthropics/knowledge-work-plugins describes it, `GetVideoPipe()` on an `IZoomVideoSDKUser` returns an `IZoomVideoSDKRawDataPipe*` with `subscribe(resolution, delegate)`, `unSubscribe(delegate)` and `getVideoStatus()`.

The delegate is Ingrid's own callback, an `IZoomVideoSDKRawDataPipeDelegate`, which sits at Level 5 of the hierarchy. It receives `onRawDataFrameReceived(YUVRawDataI420*)` for frames and `onRawDataStatusChanged(status)` for status changes.

```cpp
IZoomVideoSDKRawDataPipe* pipe = user->GetVideoPipe();
pipe->subscribe(resolution, delegate);
```

On this path she converts YUV to RGB and renders the result herself.